A product manager has to recommend one language model for generating practice conversations in a tutoring app. Vendors all claim quality, so she wants to see how a company in education actually made this choice.

Amira Learning, which makes the AI reading tutor Amira, chose Claude through testing, according to Anthropic's case study. Ran Liu, Chief AI Scientist at Amira, said: "We conducted extensive benchmarking across a variety of commercial and open-source models and found that Claude performed exceptionally well."

Human judgment was part of the evaluation. Content experts assessed the quality and educational value of the dialogues that Claude generated, and the case study reports that Claude consistently earned high scores from them. That record, it says, made Claude the clear choice for Amira's educational application.